**Q: Chained Zoom calls: if the token lacks permission for a nonessential step, I should skip that step and keep going, right?**

Right. The authorization-patterns reference in the Zoom plugin from Anthropic's knowledge-work-plugins repository calls this graceful degradation: skip optional steps rather than fail the whole chain. In its example for your own backend, fetching the meeting is marked `required: true` and needs the `meeting:read` scope (an OAuth permission), while fetching recordings is marked `required: false` and needs `recording:read`. When an optional operation `op` lacks its scopes, the code logs a warning, records the skip in `results` and continues:

```javascript
results.push({
  name: op.name,
  skipped: true,
  reason: 'insufficient_permissions',
  required_scopes: op.requiredScopes
});
continue;
```

A required operation with missing scopes still throws an error and fails the chain.